**Q: What does `root-cause-capa` add to a quality register row in the claude-for-manufacturing plugin?**

It writes four investigation fields taken from the 8D, the eight-discipline report it drafts. `eight_d_step` records the last discipline drafted and is null until an 8D is drafted. `leading_cause` is one line giving the top-ranked candidate, labelled as a candidate and never as established. `supplier_caused` is true only when the supplier-caused flag was raised. `effectiveness_check_due` is a date set only when one has been committed, and it is null until then. Two of the fields after a draft:

```yaml
eight_d_step: "D5 drafted; D6 and D8 placeholders"
leading_cause: "Candidate: bar stock from heat H-4140-2291 out of straightness spec"
```